Setting a token is not enough to make the Anthropic SDK or the `ant` CLI send it. A shell may already hold an API key from other work, and the key wins when the two are present together. A Claude Console organization needs its access token to go out when it replaces the IP allowlist through the Admin API (beta). The job should therefore run with the token in `ANTHROPIC_AUTH_TOKEN` and with `ANTHROPIC_API_KEY` unset.